**A background script that needs a plugin setting in Claude Code**

When a plugin's persistent background process needs something the user entered at a `userConfig` prompt, such as an `api_token`, the script must get that value by itself. Neither of Claude Code's two delivery routes reaches it. Inline substitution with `${user_config.*}` fails with an error because the command goes to a shell, and the `CLAUDE_PLUGIN_OPTION_<KEY>` variables exported to hooks are absent from its environment. This limit applies to plugin monitors, the commands that `experimental.monitors` declares.